Ben, a new associate product manager at a meal-delivery company, typed "why is activation down?" to Claude and wants a request that covers more ground. Claude Academy gives a full prompt for a metrics narrative in Claude Cowork. He points Claude at a folder holding his funnel export and changelog, then pastes:

```
Find the anomaly in this week's activation funnel. Segment by plan, platform, and signup source until you've isolated the driver, check it against what shipped in the same window, and write the "what happened and why" narrative with the two charts that prove it.
```

The prompt asks Claude to locate what moved, names three segments to search, ties the result to recent releases, and caps the output at two charts. It works whether or not Ben has the Product Management plugin.